**Review checklist: carrying ideas from browser-use-demo into your own product**

The Browser Automation Demo with Claude, kept in the `browser-use-demo` directory of Anthropic's claude-quickstarts repository, is a reference implementation built on Playwright with a containerized Streamlit interface. It demonstrates Claude navigating websites, interacting with DOM elements (the elements that make up a page), extracting content and filling forms. A team that borrows from it can test its plans against the guidance in the demo's README.

**Is the demo itself being shipped?** It should not be. The README marks it "Not for production use" and restricts it to learning and development purposes.

**Has prompt injection been accounted for?** Prompt injection is the case in which instructions embedded in content steer the model. The README's warning, which names no specific model version, is that Claude will in some circumstances follow commands found in content even when they conflict with the user's instructions. Such instructions may sit on a webpage or be contained in an image, and they may override the user or cause Claude to make mistakes.

**Is Claude isolated from sensitive data and actions?** This is the precaution that the README suggests for avoiding prompt injection risks.

**Does a human confirm consequential steps?** The README suggests human confirmation for decisions that may result in meaningful real-world consequences.

**Are consent tasks routed to a person?** Any task requiring affirmative consent falls under the same suggestion. The examples given are accepting cookies, executing financial transactions and agreeing to terms of service.

**Have end users agreed?** The README asks developers to inform end users of relevant risks and to obtain their consent prior to enabling browser automation in their own products.